**Slower replies and more tokens after adding close-ups**

Anja runs the platform team for an internal reporting app. Since a colleague let Claude request magnified views of uploaded charts, answers take longer and token usage has risen. She wants to know whether something is broken.

Both effects are the expected trade-off of a zoom tool, the Claude Cookbook pattern in which Claude calls a function that crops a region of the original image and returns it enlarged. Each zoom call adds a model round-trip, and every zoomed image costs visual tokens. In exchange, accuracy improves on detail-bound questions, those whose answer hinges on small text or closely spaced lines.

Anja can weigh that gain against latency and usage for her app's questions. The number of round-trips can also be bounded: the recipe passes `max_iterations=20` to the Python SDK's beta `tool_runner` as a guard against runaway loops.